**Troubleshooting: the Claude Help Center article on personal information has no instructions**

*Symptom.* You want to access the personal information that Anthropic holds on your Claude account. You open the Claude Help Center article on the subject, expecting a procedure, and find a single sentence.

*Cause.* Nothing is missing from the page. As of its March 16, 2026 date, the article "How can I access the personal information that Anthropic has on my account?" does not describe a procedure. Its only answer is a referral to Anthropic's Privacy Center.

*Fix.* Consult the Privacy Center, which is where Anthropic directs people who want more information about accessing this data.

*If your question is a different one.* The Help Center lists several related articles beside this one, each under its own title:

- "Where can I learn more about Anthropic's Privacy practices?"
- "Does Anthropic Act as a Data Processor or Controller?"
- "What Certifications has Anthropic obtained?"
- "Who owns and manages the data of my Claude for Education account?"
- "I would like to input sensitive data into my chats with Claude. Who can view my conversations?"

For access to your own account's personal information, Anthropic's stated referral remains the Privacy Center.